Where will your private Model Context Protocol (MCP) server be used? If the answer is an app or agent built with the Messages API or Claude Managed Agents, choose Claude Platform. If it is your organization's members in claude.ai, choose Claude Enterprise. Those are the two products that support MCP tunnels, the feature that lets Claude reach a private server, with Claude Platform's version in research preview.